**Q: My TypeScript Claude API handler tests `APIError` and then `APIConnectionError`, and the network branch never runs. Why?**

In the TypeScript SDK, `APIConnectionError` is a subclass of `APIError`, so your `APIError` test matches network failures first. Check `APIConnectionError` before `APIError`. The `instanceof` chain runs `NotFoundError` (404), `RateLimitError` (429), `APIConnectionError` (network), then `APIError`:

```typescript
if (err instanceof Anthropic.NotFoundError) {
  // 404
} else if (err instanceof Anthropic.RateLimitError) {
  // 429
} else if (err instanceof Anthropic.APIConnectionError) {
  // network failure
} else if (err instanceof Anthropic.APIError) {
  // any other API error
}
```

Here `err` is the value caught from the failed call. The base class `APIError` stays last.